**Troubleshooting: the tool runner stopped and the output doesn't match the schema**

*Symptom.* A loop built on the Claude SDK tool runner (beta), the helper that runs Claude's tool calls automatically, ends with a response that doesn't fit your schema. Alternatively, it raises a parse error, or a stream ends with an API error.

*Cause.* A response can, rarely, fail to match its schema. On models later than Claude 5.5, the stop reason `schema_enforcement_failed` can report this. The runner exits its loop on that stop reason, unless your code changes the messages during that turn. If you use a JSON output format, a parse error may be raised instead of a plain exit.

*Why the stream errored.* The runner uses a message thread by default wherever message threads are available. In this rare mismatch case, some streams in a thread finish with an API error. Running the tool runner without a thread is also possible.

*Diagnosis.* Look at the stop reason on the final message. In Python:

```python
final_message = runner.until_done()
if final_message.stop_reason == "schema_enforcement_failed":
    print("Output did not match the schema")
```

*Fix.* Retry by creating a new runner whose messages omit the failed turn.

*Did the failed turn's tools run?* Normally the runner leaves them unexecuted. SDK age is one exception: versions released before August 26, 2026, can execute the calls of a failed turn, including a call that is unfinished. Upgrade to the latest version of your SDK. If you execute tool calls in your own code, confirm that the stop reason is `tool_use` before running any of them.